**I hate offer letters that read like a form. Is there anywhere in the Small Business plugin's letter to say something personal to the person I'm hiring?**

There is, in the first paragraph. The offer letter template in the job-post-builder skill of Anthropic's Small Business plugin opens by offering the position, naming the job title and the company. Its next sentence begins "We were genuinely impressed by" and continues with a placeholder for a brief, specific, warm note about the candidate. The sample given is "your approach to the product design challenge and your thoughtful questions about the team's roadmap". You replace that placeholder with whatever actually impressed you about this person. The sentence then finishes by saying the company believes the candidate will be an outstanding addition to the team.